# Design note: what a locked-down Claude Code environment does and doesn't cover

On Team and Enterprise plans, an Owner can restrict Claude Code cloud sessions by setting limits on shared environments and turning off personal environments, the Anthropic-hosted environments that each belong to one person. Four details affect how far the restriction reaches.

**The domain list.** A shared environment's reachable domains are narrowed by choosing **Limited** network access and listing the domains to allow. Under the unified HIPAA configuration, domains allowed through **Allow network egress** aren't passed on to shared environments, and a separate procedure allows a domain for a shared environment.

**Work that can run elsewhere.** Turning off personal environments doesn't force everything into the shared ones. Three things can still use built-in environments managed by Anthropic:

- Code Review
- Cowork
- projects that have no environment selected

**Hosts that existing sessions may keep reaching.** Requests to some content delivery networks (CDNs) and to some package registries, such as npm and PyPI, don't pass through the agent proxy. When access to such a host is removed, a session that already exists might go on reaching it.

**Connectors that tight settings can drop.** If a shared environment is at **None**, or has ever been saved at **Limited** with **Allow package managers** cleared, its sessions can start without any MCP connector whose host is unlisted. Gather the connectors that members enable on sessions and scheduled tasks. For each one worth keeping, the Owner selects **Limited** and enters the host from the connector's server URL in **Allowed domains**. Sessions started after that edit get the connector.